**Can a workload profile justify starting lower in the grid?**

No. A developer who learns that a Claude workload is input-heavy and indifferent to effort may be tempted to skip the top tiers and begin the model × effort search near the cheap ones. The procedure keeps the staircase walk's first cell fixed whatever the profile shows. The profile is put to work elsewhere, directing repeat eval runs toward the top rows' low-effort cells or toward the bottom rows. Allocating repeats is the whole authority of the round-0 diagnostic.